"Can you fix my code?" names neither a file nor a problem. "There's a syntax error in my primes.py file that prevents it from running. Can you fix it?" supplies both, which helps Claude 4 and later models using `text_editor_20250728` locate the file and make a suitable change. Writing requests the second way is the practice of providing clear context for the Claude API's text editor tool (`str_replace_based_edit_tool`).